Amal maintains a bastion server whose login wrapper filters command output. After an update, Claude Desktop would no longer connect to it for remote coding. She first suspected the long welcome message that the server prints.

The welcome message was not the cause. Claude Desktop v6.28899.2 (2026-11-19) changed SSH setup in Code to not connect to a Linux, macOS or Git Bash host whose login wrapper, `ForceCommand` or startup file drops or changes the first line that setup's first command prints. A banner printed before that line doesn't cause this. To diagnose it, Amal opens `ssh.log` on her own computer, which shows what came instead of the expected line. She then corrects whichever of the wrapper, `ForceCommand` or startup file is removing or altering it.